**Removing the `/web-setup` token from a Claude account**

*How do I take back the GitHub token I sent with `/web-setup`? Will that log out my `gh`?*

Disconnect GitHub at claude.ai/customize/connectors. That removes the token that the Claude Code `/web-setup` command stored with your Claude account.

Disconnecting deletes the GitHub credentials your Claude Code cloud sessions use, whichever way they arrived: through the browser or through `/web-setup`. Cloud sessions have no GitHub access until you connect again.

Your local GitHub CLI (`gh`) stays signed in. The token also remains valid on GitHub, because disconnecting only removes it from your Claude account. If you want the token itself invalidated, revoke it on GitHub as a separate step.